An old shell history is all that a dental supply distributor's developer has from the day the first signing key was generated, and the relevant line has scrolled away. She needs a replacement for the order-lookup tools' Claude Enterprise MCP tunnel, which was deployed with a supplied certificate authority (CA) and key.

In a new, empty directory, this OpenSSL 3 command creates a CA for that tunnel only:

```bash
(umask 077; openssl req -x509 -newkey ec -pkeyopt ec_paramgen_curve:secp384r1 \
  -pkeyopt ec_param_enc:named_curve -nodes -sha384 -days 1825 -keyout ca.key -out ca.crt \
  -config <(printf '%s\n' '[req]' prompt=no distinguished_name=dn x509_extensions=ca \
    '[dn]' 'CN=MCP Tunnel CA' '[ca]' basicConstraints=critical,CA:TRUE,pathlen:0 \
    keyUsage=critical,keyCertSign,cRLSign subjectKeyIdentifier=hash))
```

It writes `ca.key`, an EC key on curve `secp384r1` with named-curve encoding, and `ca.crt`, a self-signed SHA-384 certificate named `MCP Tunnel CA` that is valid for 1825 days. The company CA stays out of the deployment, because whoever can read the namespace's Secrets or `data/` can read the key.